**Leaving the office while the work continues**

Aiko maintains a booking app and has a train to catch. She usually props her laptop open in her bag so a long coding task doesn't stop, which drains the battery.

A Claude Code cloud session solves this, because it runs on cloud infrastructure and persists even after she closes the laptop. She can monitor it from anywhere, including the Claude mobile app. Cloud sessions are available on Pro, Max, Ultra, and Team plans, and to Enterprise users whose seat includes Claude Code.

From her terminal she can start new cloud sessions with `--cloud` or pull a cloud session down to continue locally with `--teleport`. Both workflows require the Claude Code CLI to be signed in to the same claude.ai account, so Aiko checks which account her CLI is using before she leaves.